**Question:** People paste links into my chat app all the time, and I'd rather web fetch didn't treat those as URLs it can open. How do I switch that off?

**Answer:** Set `user_input` to `{"type": "none"}` inside `url_sources`, the parameter that controls which sources supply fetchable URLs. On the web fetch tool `web_fetch_20250910` in the Claude API beta Messages endpoint, `user_input` decides whether URLs in user messages are fetchable.

```json
{
  "type": "web_fetch_20250910",
  "name": "web_fetch",
  "url_sources": {"user_input": {"type": "none"}}
}
```

The key accepts just two variants: `{"type": "all"}`, under which all user input contributes, and `{"type": "none"}`, under which no user input does. The `only` and `except` variants that `client_tool_results` and `server_tool_results` accept are not valid for `user_input`.